**`--json-schema` with `claude -p`**

`--json-schema` takes a JSON Schema definition and, combined with `--output-format json`, makes Claude Code's non-interactive mode return output that conforms to it. The structured output appears in the `structured_output` field, next to request metadata such as session ID and usage. The field is absent if the run ends without valid structured output.

```bash
claude -p "Extract the main function names from auth.py" \
  --output-format json \
  --json-schema '{"type":"object","properties":{"functions":{"type":"array","items":{"type":"string"}}},"required":["functions"]}'
```